`GET /v1/sessions/{id}/events` fetches a Claude Managed Agents session's events, and it fills the gap left by the SSE stream, which has no replay. It belongs in every connection routine, the first connect as well as each reconnect, in this order:

```
1. GET /v1/sessions/{id}/events/stream   open the stream
2. GET /v1/sessions/{id}/events          fetch the events
3. dedupe by event ID
4. proceed
```

An event that arrives from both endpoints is handled only once thanks to the third step.